Telling the two current Haiku models apart is possible from their limits alone. If the context window is 1M tokens and output can reach 128K, the model is Claude Haiku 5.5, with alias `claude-haiku-5-5` and no separate full ID. If the window is 200K and output tops out at 64K, it is Claude Haiku 4.5, alias `claude-haiku-4-5`. A date in the ID also points to the 4.5 model, whose full ID is `claude-haiku-4-5-20251001`. Each holds Active status on the Claude API.